**Questions and Answers: The Standards Behind MCP's SEP-991**

SEP-991, a Model Context Protocol (MCP) proposal created 2025-07-07 and marked Final, let OAuth clients use an HTTPS URL as their identifier, with a JSON Client ID Metadata Document at that URL. The answers describe the proposal as accepted; the current MCP specification has the authoritative requirements.

**Was the mechanism a finished standard?**
No. It rested on draft-parecki-oauth-client-id-metadata-document-03, an unratified draft that Bluesky had implemented and few others had adopted. The authors accepted that it might evolve and that flaws or implementation challenges might still appear. They intended to align with subsequent drafts and any final standard while minimizing disruption to existing implementations.

**Why adopt a draft when Dynamic Client Registration (DCR) is ratified?**
Ratification had not spared DCR (RFC 7591) from problems. Developers trying to use it in an open ecosystem like MCP faced a number of implementation challenges, and those were the motivation for SEP-991.

**Could DCR have been improved instead?**
That was considered. DCR enhanced with software statements was rejected as more complex, since it needs JWT signing and JWKS hosting.

**What other options were turned down?**
Mutual TLS depends on a trusted client certificate authority, which does not suit an open ecosystem. Making pre-registration mandatory would hurt both developers and users in a distributed ecosystem. Changing nothing would leave server implementers with their existing pain points.

**Is there code to study?**
Yes. A prototype sits in the `modelcontextprotocol/typescript-sdk` repository as pull request #839. It demonstrates four things: a client hosting its metadata document, a server fetching and validating it, integration with MCP's existing OAuth flows, and proper error handling and fallback.